A contractor named Tomasz maintains a small HTTP wrapper that a publishing house uses for its calls to Anthropic. The wrapper adds authentication and a content type, and nothing more. He now has to add a call that swaps the storage bucket used by the company's Google Cloud project for Claude on Google Cloud's Agent Platform, and he wants to know whether the wrapper's headers are enough.

The call he needs is the Claude API's Update Google-Managed Project Data Controls endpoint, a POST to `/v1/organizations/providers/google/projects/{project_number}/data_controls`. It is a beta endpoint, and Anthropic's example request names the beta in a header:

```
anthropic-beta: google-managed-data-controls-2026-09-01
```

Tomasz extends the wrapper so that this call carries `anthropic-beta` with exactly that value. The endpoint lists `anthropic-version` as optional, while `anthropic-beta` carries no such marking, so he includes it on every request to this path.